No executor is needed in application code for web search on the Claude API, but a handler for interruptions is. Anthropic's side performs the searches, and the developer only sees the calls and their results in the response. When a turn runs for a long time, that work might be paused before Claude is finished. The process being paused is the server-side agentic loop, and the response signals the pause with `stop_reason: "pause_turn"`.